"Sends data to another service" is a label that the Claude marketplace shows on one item in the Timebase Atlas plugin's list of contents. The item carrying that label is the component named Atlas. Someone reading the listing at claude.com/marketplace/plugins/timebase-atlas before adding the plugin to Claude will find Atlas first in the list, ahead of the other twelve components.